An online retailer produces long buying guides in bulk with the Message Batches API. A developer wants cut-off guides to be completed rather than regenerated, and while updating the system's architecture notes, she assumes that adding this ability changes how the batch jobs are classified for data retention.

The continuation ability is Resumable Messages, a Claude API beta enabled by the `resumption-2026-10-08` header, which resumes a paused assistant turn with a resumption token. The feature itself is eligible for zero data retention (ZDR), subject to each model's own retention requirements.

That eligibility does not carry over to her batch jobs. Message Batches are ineligible for ZDR whether or not Resumable Messages are involved, and the same is true of message threads. Her notes should mark both as not ZDR-eligible in either case.